**`No commands match "/web-setup"` and `Unknown command: /web-setup`**

`No commands match "/web-setup"` in Claude Code's command menu, `Unknown command: /web-setup` on submitting, or a reply that the command is unavailable all mean that the command is hidden. `/web-setup` connects GitHub for cloud sessions. The usual cause is being authenticated with an API key or a third-party provider. Remove any credential that takes priority over a `/login` sign-in, restart Claude Code, then run `/login` with your claude.ai account.